Organizers of an e-sports league want a helper for their tournament infrastructure. Their wish list has three lines: a person signs off on every shell command, the helper neither searches the web nor fetches pages, and routine file work should not interrupt staff each time.

One Claude Managed Agents definition covers the list:

```json
{
  "name": "Ops Agent",
  "model": "claude-opus-5-6",
  "tools": [
    {
      "type": "agent_toolset_20260401",
      "default_config": { "permission_policy": { "type": "auto" } },
      "configs": [
        { "name": "bash", "permission_policy": { "type": "always_ask" } },
        { "name": "web_fetch", "enabled": false },
        { "name": "web_search", "enabled": false }
      ]
    }
  ]
}
```

`default_config` applies to all built-in tools, and `configs` overrides it per tool. `bash` pauses until the client sends `user.tool_confirmation`, and both web tools are off. Calls to `read`, `write`, `edit`, `glob` and `grep` fall under `auto`, so the server runs, denies or pauses each one. Those it finds safe run before any person sees them.